A listed call, in the context of Claude Managed Agents (beta), is one on the list of Claude API calls that fail from cloud sandboxes with `limited` networking. Such a call returns a 400, 403, or 404 error. One example of the 403 case is a Messages API call made with a key from the company's second Claude organization, which comes back with the message `Access restricted by network policy. Contact IT Administrator.`